**`tool_use_id` or `custom_tool_use_id`: which one?**

*I keep mixing these up when answering custom tool calls in Claude Managed Agents with Python. Are they two separate IDs?*

They carry the same value under two field names. Both take `event.id` from the `agent.custom_tool_use` event, and the type of the event that you send determines the name. A `user.tool_confirmation`, which approves or rejects a call, uses `tool_use_id`. A `user.custom_tool_result`, which delivers the tool's output, uses `custom_tool_use_id`.

```python
confirmation = {
    "type": "user.tool_confirmation",
    "tool_use_id": event.id,
    "result": "allow",
}
result = {
    "type": "user.custom_tool_result",
    "custom_tool_use_id": event.id,
    "content": [{"type": "text", "text": "All 42 tests passed."}],
}
```

The confirmation keeps the shorter name even when the tool is a custom one. Each event is sent with the beta method `client.beta.sessions.events.send`, and for an approved `ask` call the confirmation goes first.